A TypedDict class is the option in the Python Claude Agent SDK for a custom tool input schema that is typed and also has optional keys. The input schema declares which arguments a tool made with the `@tool` decorator accepts. Its simplest form, a dict mapping names to types such as `{"latitude": float}`, makes every key required, so it cannot express a parameter that Claude may leave out.